**Two ways to consume `autoPager()` with the synchronous Java client**

`autoPager()` walks through paginated Claude API results one item at a time, across all pages, and requests further pages when they are needed. With the synchronous client of the Anthropic Java SDK, its result works as an Iterable or, through `stream()`, as a Stream. The example lists message batches; on JDKs earlier than 25, replace `IO.println` with `System.out.println`.

```java
BatchListPage page = client.messages().batches().list();

// Iterable
for (MessageBatch batch : page.autoPager()) {
    IO.println(batch);
}

// Stream
page.autoPager()
    .stream()
    .limit(50)
    .forEach(batch -> IO.println(batch));
```